**Q: New results row just appeared for this round. What should I look at before believing it?**

Give it the same spot-checks that the claude-api skill's `/claude-api hillclimb` workflow requires before the loop begins (its Step 0.5). They are re-applied to every new round's row, both in the status table in `narrative.md` and, if you have the full viewer (`build-report.mjs`), in the report's Summary tab.

Go through every metric column and every perf column with three tests. Is it present? Is the value plausible? Is it consistent with the change made this round? Say the change was meant to make your Claude app call a search tool more often: the tool calls column should reflect that. A row that fails these tests points to a runner bug and shouldn't be read as a result.